**Managing Linear work in natural language**

Someone who wants to handle issues, projects and team workflows in the project management tool Linear by using natural language can find an entry for that purpose in the Claude marketplace on claude.com. That entry is the Linear connector, published at https://claude.com/marketplace/plugins/linear-connector. The page offers a link labelled "Add to Claude", which opens in a new tab.